Both the running updates and the final findings of a document review show up in one Slack thread, the one attached to the message that requested the review. To set this in motion, choose the channel that should hold the review and post your prompt there with an `@Claude` mention. This is how Claude Tag is asked to review documents. It reads the files and the checklist or policy from the tool connected to that channel, for example Google Drive, Notion, or Confluence.